**Four kinds of agentic loop**

Turn-based, goal-based, time-based and proactive are the four types of agentic loop in a progression laid out by Anthropic, with turn-based loops as the starting point. Guidance on moving from turn-based loops to the other three, and on choosing which type to use when, was published on June 30, 2026, alongside the Claude Code team's definition of agentic loops. The article that contains it is "Loop engineering: Getting started with loops".